# Design note: a timing dashboard for Claude Managed Agents sessions with async tools

**Scope.** The dashboard reads OpenTelemetry spans from Claude Managed Agents sessions (beta, header `managed-agents-2026-04-01`) that have async tools. A span records one piece of work in a trace, and a child span is nested under a parent span. The dashboard should show how each turn spent its time.

**Decision 1: group calls by their parent turn span.**
For a call that the API runs, the span is a child of the turn span in which that call runs. The dashboard uses this parent relationship to place each such call.

**Decision 2: draw calls and model requests on parallel rows.**
An API-run call's span may share time with model requests. A layout that forces everything into a single sequence would misrepresent the session. For the same reason, the dashboard doesn't compute elapsed time by summing call spans and model request durations. If a call and a model request both cover the same 10 seconds, the sum reports 20 seconds for 10 seconds of elapsed time.

**Decision 3: don't count turn spans as turns.**
Each turn span corresponds to one period of `running`. Going idle at `requires_action` splits a turn across multiple turn spans, so a count of turn spans can exceed the number of turns. The dashboard labels that figure "running periods."

**Decision 4: label the call count precisely.**
Calls that have no event produce no span. The figure is labeled "calls with spans," because it may be lower than the number of calls that were made.

**Out of scope.** A per-script panel built from script spans isn't possible, because a script has no OpenTelemetry span.